Claude Code 1.0.45 restored namespacing in custom slash command names, based on the subdirectories that hold the command files. The subdirectory name becomes a prefix, separated from the command name by a colon. For example, this file:

```
.claude/commands/frontend/component.md
```

became the command `/frontend:component` in that release, rather than `/component`.